Every request from Fatima's support bot starts with the same long product manual. The bot is a C# app built on Microsoft.Extensions.AI, and she wants the repeated text to be reused between calls. She would also like some way to investigate when reuse does not seem to happen.

Prompt caching fits, and the Anthropic C# SDK added three related pieces. Version 12.8.0 (2026-02-19) added top-level cache control, also called automatic caching. Version 12.17.0 (2026-04-23) added prompt caching support to Microsoft.Extensions.AI through an extension named `WithCacheControl`. Version 12.21.0 (2026-05-13) added support for cache diagnostics, which was a beta. Because her app goes through Microsoft.Extensions.AI, Fatima needs 12.17.0 for `WithCacheControl`. She chooses 12.21.0 or later so that the cache diagnostics beta is available as well.